A sales coordinator at a furniture wholesaler, Tobias, moves the same customer details between a document, an inbox, a spreadsheet and a calendar every week. He asks a colleague whether any suite of office tools was designed with AI agents in mind from the start, or whether they are all older products with an assistant added on.

The Ambiguous listing in the Claude marketplace speaks to that question. Ambiguous, which calls itself a workspace for human-AI collaboration, says it offers 17 productivity apps rebuilt from scratch so that work flows across them. The listing names six of them: Docs, Mail, Chat, Sheets, CRM (customer relationship management) and Calendar, followed by "and more." Those are the maker's claims, and Tobias can compare the named apps with the four he juggles now: Docs, Mail, Sheets and Calendar all appear among the 17.